The Zoom Events Reports group includes a survey report, a chat transcripts report and a custom report, and the partner-built Zoom plugin in Anthropic's knowledge-work-plugins repository lists a granular OAuth scope for each. "Get event survey report" uses `zoom_events:read:list_session_surveys`. "Get chat transcripts report" uses `zoom_events:read:chat_transcripts`. "Get custom report" uses `zoom_events:read:custom_report`. All three scopes are listed a second time with the `:admin` suffix.

```
zoom_events:read:list_session_surveys:admin
zoom_events:read:chat_transcripts:admin
zoom_events:read:custom_report:admin
```